Yuki, a platform engineer at a logistics firm, is building an inventory page for Zoom add-ons. It should list them, show recent API traffic, link into an add-on, and display details for each add-on and user.

The Zoom plugin for Claude in Anthropic's knowledge-work-plugins repository lists the Zoom Marketplace App API's OAuth scopes (permission strings) in `granular-scopes.md`. Three of her calls have only an `:admin` scope. Listing apps needs `marketplace:read:list_apps:admin`, getting API call logs needs `marketplace:read:list_api_logs:admin`, and generating a Zoom App Deeplink needs `marketplace:write:app_deeplink:admin`.

The other three list both a plain scope and its `:admin` form: app information (`marketplace:read:app`), user entitlements (`marketplace:read:list_user_entitlements`) and a user's custom field values (`marketplace:read:custom_fields`). The deeplink call takes a write scope, so Yuki's otherwise read-only page needs one write permission.